A founder who wants to reserve attention for the responsibilities only a founder can tackle must first know exactly where that attention goes today. Finding out means writing down each recurring task, each decision that reaches the founder's desk, and each workflow that runs only when the founder remembers it. For startups in the Launch stage, which follows the MVP stage, Anthropic's Founder's Playbook for building an AI-native startup recommends producing this record as a structured audit of current operational load, run with Claude Cowork.